**Some rows above the Claude Code prompt draw while the log says none did**

If the combined rows of several mods are too large for the band, the area above the Claude Code prompt, the rows that fit continue to appear. The message for this case suggests otherwise with its last words, so seeing rows on screen does not contradict it. It names the `AbovePrompt` render site and reads `hooks: ui.render (AbovePrompt) refused: a row past the limits of the band; nothing was drawn`. Smaller trees from the mods drawing there are the fix.